The Outcomes page and the Skills page of the Claude Managed Agents docs share a running example, according to the launch-your-agent skill's example bank (collected 2026-06-14): a financial analyst building a DCF (discounted cash flow) model in .xlsx. On the Outcomes page the model is a rubric-graded spreadsheet deliverable, and on the Skills page it illustrates the `xlsx` skill. The quickstart has its own default agent, a coding assistant that writes code, runs it and verifies the output file.